A small, short, low-risk trial with internal monitoring can run without a data and safety monitoring board. In that case the sponsor or medical monitor performs periodic safety review, and the institutional review board looks at the study at continuing review. A board is needed for mortality or morbidity endpoints, serious toxicities, vulnerable populations, large multi-site designs, blinded trials that have interim analyses, and NIH-funded work (risk-based). These DSMB/SMC criteria apply to all studies in Section 10.6 of Anthropic's clinical-trial-protocol skill, in the anthropics/healthcare repository.